Jackson is the library that the Anthropic Java SDK depends on for JSON serialization and deserialization. By default the SDK brings in version 2.19.4, and it is compatible with version 2.13.4 or higher. Older Jackson versions contain bugs that can affect the SDK. Not all of those bugs have a workaround inside the SDK, and for those the expected fix is that the user upgrades Jackson.